For weeks, the log collector that Amara inherited on a state security operations team pulled events from Claude and came back with nothing. Then the empty responses turned into `410` errors.

Her tool was calling the old Compliance API address of Claude for Government Web. In a breaking change, Claude for Government release 2026.11.24.1 made that old address return a `410` error in place of an empty list of events, so a tool still pointed there now fails visibly. Retrying the same address won't help. A SIEM (security information and event management system) or other log tool that still calls it needs to move to the current Compliance API, and the move requires a new key. Amara obtains a new key, replaces both the address and the key in the collector's configuration, and retires the old job.